What a person can see of their company's BILL records through Claude depends on who is signed in, because the connection acts as that user and carries over the permissions, access and data the user has in BILL itself. Claude can read those records through the connection but cannot change them, as the BILL integration in the Claude marketplace is read-only.